# Claude for Legal: questions and answers on common problems

These answers concern the plugins and scripts in the GitHub repository anthropics/claude-for-legal.

**Why does a skill give generic output?**
The README calls skipping setup the single most common reason. Each plugin's skills read a practice profile, the plain-English record of a team's playbook, escalation rules and house style. Running `/<plugin>:cold-start-interview` writes it to `~/.claude/plugins/config/claude-for-legal/<plugin>/CLAUDE.md`.

**Why are citations unverified?**
Citations stay unverified when no research tool is connected, so the README's advice is to connect one at the start. The citation guardrails look for CourtListener, Trellis, Descrybe and Solve Intelligence.

**Must a skill be called by name?**
No. Claude uses skills automatically when they are relevant. A user can also trigger one directly, for example with `/privacy-legal:dsar-response`, `/litigation-legal:claim-chart` or `/commercial-legal:review`.

**Where is a skill defined, and does anything need compiling?**
A skill's definition is at `<plugin>/skills/<skill>/SKILL.md`, inside a self-contained practice-area plugin directory that also bundles agents, hooks and a template practice profile. There is no build step; the README describes everything as markdown and JSON.

**Can subagents delegate further in a Claude Managed Agents deployment?**
Only one delegation level is supported. Subagent delegation, `callable_agents`, is a Research Preview capability.

**How does one deployed agent hand work to another?**
The handoff goes through the user's own orchestration layer. The repository provides `scripts/orchestrate.py` as a reference event loop for routing `handoff_request` events between agents, and the per-agent READMEs carry handoff guidance.